**Q: I'm a founder using the ai-governance-legal plugin without a law degree. What happens when I get to something like signing a vendor contract?**

The plugin pauses at that point. During the cold-start interview, which sets up ai-governance-legal from Anthropic's claude-for-legal repository, non-lawyer users are told that the plugin will stop before steps that have legal consequences. The examples it names are approving an AI use case for deployment, signing a vendor AI agreement, and certifying an impact assessment. At such a step, it asks whether you have reviewed the matter with an attorney. It also puts together a short brief so that your conversation with the attorney is fast.